**Q: Two hillclimb reports are floating around our team chat and nobody remembers which data each came from. Is anything recorded that would tell us?**

Check the grey header bar. It shows the optional `source` object from the hillclimb `state.json`, which records provenance:

```ts
source?: {
  path:         string,
  n_files:      number,
  content_sha:  string,
  generated_at: string,
}
```

`path` is the relative path of the data directory, and `n_files` is a file count. `content_sha` is a sha256 computed over the sorted (relpath, file-sha) pairs, which lets you compare the data behind the two reports. `generated_at` is an ISO 8601 timestamp. Since `source` is optional and the renderer hides absent fields, a report built from a state without it has no such bar.